**Decision guide: provisioning Claude Managed Agents resources with the CLI or with PHP**

Managed Agents sessions run against two resources, an agent and an environment. Both can be provisioned in either of two ways.

**Choose `ant apply` by default.** Defining agents and environments as version-controlled files and syncing them with this CLI command is the recommended approach. It sets a clear boundary. The `ant` CLI handles create and update operations, known as the control plane. The PHP application handles the data plane, meaning that it opens sessions with an agent ID it has stored.

**Choose SDK calls when provisioning must be programmatic.** The Anthropic PHP SDK can create both resources itself. A setup script for that case, written with `$client` as an `Anthropic\Client`, looks like this:

```php
$environment = $client->beta->environments->create(
    name: 'my-dev-env',
    config: ['type' => 'cloud', 'networking' => ['type' => 'limited', 'allow_package_managers' => true, 'allow_mcp_servers' => true]],
);

$agent = $client->beta->agents->create(
    name: 'Coding Assistant',
    model: 'claude-opus-5-6',
    system: 'You are a helpful coding assistant.',
);

echo "{$environment->id}\n"; // env_...
echo "{$agent->id}\n";
```

The `config` array selects a `cloud` environment whose networking type is `limited`, with `allow_package_managers` and `allow_mcp_servers` both true. The environment ID is recognizable by its `env_` prefix.

**Rules that hold under either choice.** The agent persists after creation, so its ID is saved and reused by every later `$client->beta->sessions->create` call. In production, `agents->create` runs as part of setup and is kept away from the code that serves requests.